Before any shared convention existed, Noor's team was already serving agent instruction folders over MCP, using FastMCP's SkillsProvider. Her manager now asks whether conforming to the standard means rethinking what their instructions do.

According to SEP-2640, the MCP Skills Extension proposal created 2026-04-23, it does not. Existing implementations that use other `skill://` URI structures need to adjust in order to conform, but the changes are mechanical and not semantic. A skill remains a directory with a `SKILL.md` in the Agent Skills format.

The proposal named FastMCP's widely used SkillsProvider as a notable case and reported that it diverged in three places: URI structure, discovery (a per-skill `_manifest` versus a central index) and metadata mapping. It called coordinating that migration a near-term priority of the Skills Over MCP Working Group. Noor can scope the work around those three areas.